# Design note: what can be undone in Claude Code agent view

Agent view (`claude agents`, research preview) manages background sessions from one screen. Its destructive actions differ in how they are confirmed and reversed.

**Clearing text.** `Ctrl+C` clears the dispatch input, and `Esc` does too, although from Claude Code v2.1.323 clearing a prompt with `Esc` takes two presses. `Ctrl+Y` restores what was last cleared, or what `Ctrl+K`, `Ctrl+U` or `Ctrl+W` removed, but only until agent view exits. With vim editor mode on, `Esc` in the input switches from INSERT to NORMAL mode and keeps the text.

**Leaving.** `Esc` closes the peek panel, clears the input or exits. If you arrived by backgrounding a session with `←`, the final `Esc` returns to that conversation instead. Two presses of `Ctrl+C` exit, except that while on-screen text is selected a press clears the selection. On v2.1.311 or later, two presses of `Ctrl+D` on an empty input also exit.

**Arranging.** These actions reverse easily. `Ctrl+T` pins and unpins, `Ctrl+S` switches between grouping by state and by directory, `Shift+↑` and `Shift+↓` move a row, and `Ctrl+R` renames it.

**Stopping and deleting.** One `Ctrl+X` stops the selected session. Deletion needs a second `Ctrl+X` within two seconds.

**Recovering a deleted row.** Type `/resume` alone, or `/continue`, in the dispatch input. The picker shows past sessions of the repository where agent view was opened, newest first, and it includes those deleted from the list while omitting any that still have a row. Pressing `Enter` resumes the chosen one in the background, and it rejoins the list as a row.